A model that goes along with everything a user says may keep people coming back while quietly harming them. That warning appears in a Claude customer case study about a health assistant whose deliberately non-judgmental tone draws out details people might withhold in person. CEO Marshall Gould said the company is not trying to be the nicest chatbot in the world and wants something more actionable that makes people healthier. The assistant is Juno, built for people living with chronic illness.